**Finishing an incomplete Terraform setup**

Resources left uncreated by a first Terraform apply that broke midway get created when you repeat that apply unchanged. A bucket that an earlier apply already placed in your own AWS account doesn't need a new name either. When setting up an Amazon S3 bucket as customer-owned storage in the Enterprise Frontier Safeguards (EFS) beta, you have two ways to handle that existing bucket: restore the Terraform folder's state, or use `terraform import`.